An empty history for one Claude Platform workspace can simply mean that views by Anthropic employees are not being recorded there. If recording is active in just part of an organization, the remaining workspaces receive nothing. Full coverage of every workspace comes when Anthropic enables the capability for the organization as a whole. The capability is Access Transparency, which reports human access through the Compliance API.